# Task finder for the admin.claude.com parent console

After a company enrolls in Claude centralized management (in beta on Enterprise plans), its parent organization owners and admins work in a console at admin.claude.com. The parent represents the company, and child organizations are the individual Claude organizations below it.

| Task | Page |
|---|---|
| Rename the parent organization | General |
| Look up the parent organization ID | General |
| See each child organization's type and ID | Organizations |
| Block new organizations on verified domains | Organizations, Security section |
| Manage single sign-on (SSO) and Require SSO for Claude and Console | Identity providers and Domains |
| Provision users and groups with directory sync (SCIM) | Identity providers |
| Verify an email domain | Domains |
| Limit connectors on company domains to enterprise accounts | Domains |
| Create, see, disable or delete parent-level Compliance API keys | API keys |

## Notes on individual tasks

**Renaming.** The new name is used everywhere the parent is named, the organization switcher included.

**The parent ID.** An admin who needs it before enrollment can copy it in Claude from Organization settings > Organization and access, or in Console from Settings > Organization.

**Blocking new organizations.** The control is called Restrict organization creation, and it covers personal accounts as well as other new organizations on the verified domains.

**Require SSO.** It's set domain by domain.

**Compliance API keys.** The API keys page also shows parent-level keys that were created from any child organization, and those can be disabled or deleted there. A child organization is still able to create keys for itself.